**The resume line in Claude Desktop's `main.log`**

`main.log`, in the device's logs directory, records why Claude Desktop's resume accepts or refuses a Linux or macOS SSH host. Find the newest line that contains `[SSH] Whether conversations on <host> may be resumed here:`. Before Claude Desktop 18.19841.0, look instead for `[SSH] Whether Claude Code on <host> goes to Amazon Bedrock and is held to it:`. The last word of the line is the result, and `bound` means that the host qualifies.